**Q: I build financial models all day. If a colleague hands me a brief in Word, can Claude turn it into a working spreadsheet with actual formulas?**

Yes. Claude for Excel, part of Anthropic's Claude for Microsoft 365, handles this case. When you ask Claude to build the model behind a Word brief, it opens Excel, pulls the numbers from the document, and builds real formulas across multiple tabs. Anthropic lists three other things that Claude for Excel supports: you can ask about any cell, update assumptions without breaking formulas, and build models from scratch. It therefore covers both new models and changes to an existing workbook.